A shared template and a pre-flight checklist apply to each entry among the Claude Code setups that the Anthropic DevRel team publishes, whether the entry is a hook example, a `CLAUDE.md` file, a `settings.json` example, a workflow or a mod. The template is the file `_template/README.md`. The claim that every entry follows both comes from `claude-code/README.md` in anthropics/claude-code-playground, which also calls the entries personal setups shared as-is, not recommendations.